Three things make a Python request's system instruction apply to the current turn only: the call goes through the SDK's beta messages method, the beta header is listed in `betas`, and the `role: "system"` message after the user turn sets `clear_at` to `"next_user_message"`. The result is a turn-scoped system message, a Claude Messages API beta feature, sent here to `claude-opus-5-6` with `client.beta.messages.create`.

```python
client = anthropic.Anthropic()

response = client.beta.messages.create(
    model="claude-opus-5-6",
    max_tokens=4096,
    messages=[
        {"role": "user", "content": "Write release notes for the new search feature."},
        {
            "role": "system",
            "clear_at": "next_user_message",
            "content": "The reader is on a phone: use three short bullets.",
        },
    ],
    betas=["mid-conversation-system-clear-at-2026-08-21"],
)
```